**Saved replies that end mid-sentence**

A newsletter editor's tool glues together the fragments of text that stream from a Claude Managed Agents (beta) session and stores the result as the draft. Now and then a stored draft is missing its ending.

Those fragments are `event_delta` events, sent on stream connections that opt in with `event_deltas[]`. They are best-effort incremental updates and may stop early, so they suit a live display and not the saved copy. The complete content arrives in the buffered event, the final `agent.message` whose `id` equals the delta's `event_id`. The same `event_id` matches `event.id` on the `event_start` that opened the preview.

The tool should key each preview by that id, then replace the preview with the buffered event's content and store that. A model request that ends early through an error or interrupt produces no buffered event; its terminal `span.model_request_end` closes the preview.